The only IT administrator at an architecture firm manages its Claude Enterprise account, which is on consumption pricing. The partners keep asking him what next month will cost, and he has no time for a long project.

Anthropic's on-demand webinar "Scaling Claude with Cost Controls" addresses his position directly. Its stated aim is to make consumption-pricing spend predictable with a lightweight setup that one admin can turn on the same day. The setup has four parts:

- model defaults
- per-teammate spend visibility
- natural language cost answers from Analytics Chat
- usage and cost reporting through the Analytics API

Because Anthropic designed the setup for a single admin, he can handle it alone. The 45-minute session demos important settings throughout, so he can watch it and then switch on the four parts that day.